An IT administrator at a logistics firm is connecting an internal shipment-tracking tool, and Entra ID keeps refusing sign-in with `AADSTS9010010`. Entra ID returns that error when the URL sent as the OAuth `resource` parameter is not an Application ID URI in the tenant.

In Claude Desktop on 3P, the tool is an entry in `managedMcpServers`, the managed list of MCP servers. Setting `oauth.omitResource` stops the app from sending the parameter; use it only if the identity provider rejects it. With Entra ID, write `oauth.scope` in full:

```json
"oauth": {
  "clientId": "<client-id>",
  "tenantId": "<tenant-id>",
  "scope": "api://<app-id>/<scope>",
  "omitResource": true
}
```

The scope alone now says which API the token is for, so it must name this server's own app. A scope for another app is accepted, and this server then receives a token meant for that app. The setting requires `clientId`, an API scope, and exactly one of `tenantId`, a single `authorizationServer`, or `authorizationUrl` with `tokenUrl`; otherwise the entry is not loaded.